To keep a model's reasoning apart from its finished output, a prompt can assign each to its own tags. Anthropic's November 10, 2025 article "Best practices for prompt engineering for 2026" shows this with a donor email, where the reasoning goes in `<thinking>` tags and the email goes in `<email>` tags. This is structured chain of thought, one of three common forms of asking for step-by-step reasoning that the article describes. Spelling out specific reasoning stages in the prompt is guided chain of thought, and merely adding "Think step-by-step" to the instructions is basic chain of thought.